**Each control over workflow runs, and the gap it leaves**

Self-hosted Claude Managed Agents offers several ways to restrain dynamic workflows, the beta feature in which an agent's script starts many agents as a background workflow run. A run can by default start 1,000 agents and continue for about a day. Every control below has a limit, so match it to the problem.

| Control | What it does | What to keep in mind |
|---|---|---|
| Session budget, set by clients (in cents: "500" is $5) | Limits cost on a session whose agent has workflows | At the budget, each running agent finishes its current model request, so spending can reach several times a small budget |
| Lower `workflows.max_live_threads_per_run` | Fewer agents at once, for a smaller overrun | Applies to each new run |
| Lower `workflows.max_live_threads` | Fewer agents at once, for a smaller overrun | Covers all of a session's runs together |
| Lower `workflows.max_agents_per_run` | Smaller runs | Counts the agents each new run can start |
| `end-run <session-id> <run-id>` or `end-run <session-id> --all` | Ends one run, or all of a session's runs | An ended run can't be resumed, and the agent can start another |
| Archive the session | Prevents the session's agent from starting a new run | Save needed files first |
| Turn dynamic workflows off on the server | Disables the feature server-wide | Runs already open go on until they finish or are ended |

The three `workflows.max_*` keys live in the settings file, and an edit must be applied. The `end-run` forms are arguments to `cma-server sched -config /etc/cma-server/config.yaml`, and passing `runs` instead lists the open runs so you can find their session and run IDs.